**I've run clusters for years. Can't I isolate Claude Code sessions on a multi-session runner with the kubelet's `singleProcessOOMKill`, or just `ulimit -v` in the wrapper script?**

Neither works. On Kubernetes, sessions that share one self-hosted runner's memory limit can't be separated with either value of `singleProcessOOMKill`. A memory `ulimit` in your wrapper script falls short too, because the kernel enforces a value like `ulimit -v` on each process individually, which leaves the session's total memory uncapped.

To keep one session from ending the others, run each runner at `--capacity 1` under its own memory limit, sized for one session. On Kubernetes that means one runner per container with `limits.memory` set. Claude Code self-hosted environments are in public beta on Team and Enterprise plans.